**Why a connector may ask for more access than expected**

A person who plans to use only a few tools may see a longer permission list during sign-in than those tools call for. That occurs with Claude custom connectors, which link Claude to remote MCP servers, because Claude requests whatever permissions the server advertises. A server can make that list narrower. On the user's side, the guidance is to read the list with care, reduce the scopes where that's possible, and refuse access when the request looks unnecessary.